Anyone who guesses the URL can currently kick off a board-game publisher's rulebook-proofing agent, because the receiver starts working as soon as a request lands.

The fix is signature verification ahead of any work. Anthropic's sample Python webhook handler for Claude Managed Agents self-hosted workers (beta on the Claude API and Claude Platform on AWS) makes it the first step:

```python
import standardwebhooks

try:
    event = client.beta.webhooks.unwrap(raw.decode(), headers=headers)
except standardwebhooks.WebhookVerificationError:
    return {"error": "signature verification failed"}, 401
```

Here `client` is an `anthropic.AsyncAnthropic` instance, `raw` is the request body in bytes, and `headers` holds the request headers. A delivery that fails the check gets a 401, and nothing is started. The `standardwebhooks` module is installed by the `anthropic[webhooks]` extra, and the host must have `ANTHROPIC_WEBHOOK_SIGNING_KEY` exported so that payloads can be verified.